"Meeting Details with Event Subscription", a guide in the partner-built Zoom plugin for Claude (anthropics/knowledge-work-plugins), names several patterns it calls implementation-heavy orchestration: token refresh locks, retries, queue-based webhook handling, and circuit-breaker and reconciliation fallbacks. It leaves them to three separate reference files in the plugin:

- `../references/automatic-skill-chaining-rest-webhooks.md`
- `../references/meeting-webhooks-oauth-refresh-orchestration.md`
- `../references/distributed-meeting-fallback-architecture.md`